Streaming a session to an RTMP endpoint such as YouTube, saving a recording to Zoom cloud, turning speech into text in real time, and supporting breakout rooms through subsessions are all available from one C++ library. So are in-session messaging, command channels, whiteboards and screen share annotations, alongside basic session join and leave. That library is the Zoom Video SDK for Linux, and this feature list comes from the `video-sdk/linux` skill of the Zoom plugin for Claude.